**Q: Two Zoom SDK errors on my list today: something about SharedArrayBuffer, and "DLL not found". Fixes?**

According to the SDK troubleshooting table in the Zoom plugin for Claude (Anthropic's knowledge-work-plugins repository), each may come from something missing.

A SharedArrayBuffer error may be caused by missing headers. The solution is to add COOP/COEP headers (Cross-Origin-Opener-Policy and Cross-Origin-Embedder-Policy) to your server.

A "DLL not found" error may be caused by missing files. The solution is to copy all of the DLLs from the SDK's bin folder; the table writes "ALL" in capitals, so take the whole set and not a selection.